**Q: Given one of our telemetry destinations, how can I tell which workspaces have been added to it? I'd like to do it from a TypeScript script with the Anthropic SDK.**

Each telemetry destination has a nested `workspaces` resource in the Anthropic TypeScript SDK. Call its `list` method with the destination's ID and a params object:

```ts
const workspaces = await client.organization.telemetryDestinations.workspaces.list(
  destinationID,
  { ...params },
);
```

This sends GET /v1/organizations/telemetry_destinations/{destination_id}/workspaces and returns a `TelemetryDestinationWorkspacesPageCursor` of that destination's workspaces. Watch the first argument when you move on to editing: `list` starts with the destination ID, but `add` and `remove` on the same resource start with the workspace ID.